**Q: We ship a small app and keep our users updated on Discord. I always struggle with release posts. Is there anything in Discord Messages Skills by Automations.app for that?**

Yes, look at the skill called `discord-announcement-writing`. It's one of the skills in the Discord Messages Skills by Automations.app plugin in the Claude marketplace, and it writes Discord community announcements, release notes, product updates and important notices. Its description says it works from verified availability, impact and reader instructions. For a release post, that means confirmed details on availability, on what the update affects and on what readers should do. Like the rest of the plugin, it only writes the text and does not send it to Discord.